**Q: I'm building an MCP client. How do I tell servers that my sampling support handles tools, or context inclusion?**

You declare them as sub-capabilities of sampling, the Model Context Protocol feature where a server sends `sampling/createMessage` to the client. SEP-1577 (Sampling With Tools, created 2025-09-30) added two optional objects:

```typescript
interface ClientCapabilities {
  ...
  sampling?: {
    context?: object;
    tools?: object;
  };
}
```

Declaring `tools` allows requests to carry `CreateMessageRequest.params.tools` and `toolChoice`. Declaring `context` allows `CreateMessageRequest.params.includeContext` values other than `"none"`. Both are optional, so a client can leave context support out. SEP-1577 has Final status and is kept as a historical record of the accepted design, so the current MCP specification and its changelog are authoritative.